An `apc_` ID names one credential in a Claude Tag Bundle, but it isn't guaranteed to last. Updates through the Claude Tag API (beta, Claude Enterprise organizations only) leave it unchanged. When a person replaces the secret in claude.ai, the credential receives a new ID, and requests with the old one return `404`. Any system that stores the ID should be able to list the Bundle's credentials and pick up the current value.